A junior developer at a logistics firm wants a small helper that cuts any text into fixed-length pieces, each repeating a bit of the previous one, for a RAG (Retrieval Augmented Generation) pipeline. The Claude Academy course "Claude with Amazon Bedrock" provides a character-based chunking function in Python:

```python
def chunk_by_char(text, chunk_size=150, chunk_overlap=20):
    chunks = []
    start_idx = 0

    while start_idx < len(text):
        end_idx = min(start_idx + chunk_size, len(text))
        chunk_text = text[start_idx:end_idx]
        chunks.append(chunk_text)

        start_idx = (
            end_idx - chunk_overlap if end_idx < len(text) else len(text)
        )

    return chunks
```

By default, each chunk holds up to 150 characters, and the next chunk starts 20 characters before the previous one ended. Once `end_idx` reaches the end of the text, `start_idx` is set to `len(text)` and the loop stops. Cuts can still land in the middle of a word.